Chatamatic is a plugin listed on the Claude marketplace, at claude.com/marketplace/plugins/chatamatic. According to its listing, it lets a user set up comment-to-DM campaigns from their AI. A DM is a direct message, and a comment-to-DM campaign is one in which a keyword in a comment or message prompts a message back to that person. The listing names five platforms for these campaigns: Instagram, Facebook, Threads, LinkedIn and WhatsApp.